`aud_tenant` matters to authorization server operators whose customers can have several accounts. For Claude Managed Agents workload authorization grants (agent JWTs, in beta by request), the operator gives each account an identifier, such as `acme-prod`, for the customer to set as `aud_tenant`. A server that uses it rejects any grant without it, checks that the named account belongs to the customer identified by `iss`, and issues the token for that account.